**How does my sales engineer get changes into my Claude Slides deck? He left a comment for Claude and nothing happened.**

A teammate with edit access to a Claude Slides deck has two options. He can change a slide himself, or he can leave a comment asking Claude to make the change. Edit access is something you grant when you click Share and add him, and a new deck stays closed to other people until you do.

When Claude doesn't respond to a comment, there is a fallback: copy the comment and paste it into the chat where you built the deck, so the request reaches Claude there.